**Mixing a retrieved passage with ordinary text in a Go user message**

A single user message to the Claude API can hold a retrieved passage and plain text side by side. In the Anthropic Go SDK, the plain text comes from `anthropic.NewTextBlock`. The passage, described by an `anthropic.SearchResultBlockParam`, gets wrapped before it is handed to `anthropic.NewUserMessage`: take its address with `&` and assign that pointer to the `OfSearchResult` variant of `anthropic.ContentBlockParamUnion`.

```go
wrapped := anthropic.ContentBlockParamUnion{
    OfSearchResult: &anthropic.SearchResultBlockParam{
        Source:  "https://shop.example.com/shipping",
        Title:   "Shipping",
        Content: []anthropic.TextBlockParam{{Text: "Orders ship on weekdays."}},
    },
}
msg := anthropic.NewUserMessage(wrapped, anthropic.NewTextBlock("When do orders ship?"))
```